`compact-2026-09-04` is the beta header required for keep-tail compaction on the Claude Messages API. In keep-tail compaction, the application sends older turns to be summarized and then resends the newest turns word for word after the returned summary block. The feature is in beta and works on select models only, such as Claude Opus 5.6 on the Claude API. The compaction request carries the header, and so does the request that follows it. In the Python SDK it is passed through `betas`:

```python
summary = client.beta.messages.create(
    model="claude-opus-5-6",
    max_tokens=16000,
    betas=["compact-2026-09-04"],
    messages=older,
    compaction={"type": "summarize"},
)
```

Here `older` holds the messages before the cut point.